**Incident handoff note: axt-verify reports that the log does not extend the saved checkpoint**

*What happened.* The scheduled `axt-verify` job for our Access Transparency transparency log (a Claude Platform beta) ended with exit status `1`. The log could not prove that it extends the checkpoint, the signed commitment to the log's entries, that our previous run saved.

*Classification.* Status `1` is a verification failure and counts as a security finding, not a transient error. Status `0` would have meant nothing failed.

*Benign cause considered.* One pattern calls for a release check first: every new event failing because its inclusion proof does not reproduce the signed root hash, which can come from a release that does not rebuild the log's newest leaf version. Our failure is at the checkpoint level, so that explanation does not apply.

*Evidence.* For a log that shrank or cannot prove extension, the output includes both checkpoints and the proof, so it stands on its own. We are keeping that output and the state file.

*Escalation.* Report to our Anthropic account representative or Anthropic support (support.claude.com).

*For the next shift.* Other checkpoint problems also produce status `1`:

- a wrong origin line, or no valid signature from one of the keys built into the release
- a malformed signed note, for example a root hash that is not 32 bytes
- two signed checkpoints with the same tree size but different root hashes
- a `--from` checkpoint file that does not verify under the release's built-in ECDSA key
- a `--from` or `--from-trusted` file whose origin belongs to a different organization